**Q: We route anthropics/commerce-agents traffic through our own gateway. Does enabling `clear_tool_results_above_tokens` require anything from it?**

Yes, the gateway has to let the `anthropic-beta` header through. The field turns on the API's server-side context editing, which is a beta feature. On requests that carry the field, the runtimes pass the beta name `context-management-2025-06-27` through the SDK's `betas` parameter, and that parameter becomes the `anthropic-beta` header. On the AWS Bedrock Invoke API, the name also goes into the request body's `anthropic_beta` list, in addition to the header. With server-side clearing on, the turn loop calls `beta.messages.stream` in place of `messages.stream`.